**Troubleshooting streamed Claude responses in the Python SDK**

**Symptom: the output shows event objects instead of readable text.**

```python
stream = client.messages.create(
    model=model,
    max_tokens=1000,
    messages=messages,
    stream=True
)

for event in stream:
    print(event)
```

This loop is working as intended. With `stream=True`, Anthropic's Python SDK hands you the raw stream events, so the printout starts with a `RawMessageStartEvent` and continues with a `RawContentBlockStartEvent`. If the goal is text for a user, switch to `client.messages.stream` and read `stream.text_stream`, which drops everything except the actual text content automatically:

```python
with client.messages.stream(
    model=model,
    max_tokens=1000,
    messages=messages
) as stream:
    for text in stream.text_stream:
        print(text, end="")
```

**Symptom: text arrives in uneven pieces, sometimes a whole sentence at once.**

Uneven chunks are normal. One event is not guaranteed to equal one word, and a chunk may contain multiple words or complete sentences. How large it is depends on how quickly Claude generates that portion of the text. Display code should accept chunks of any such size and should not assume a word-per-event rhythm.

**Symptom: it is unclear which closing event means what.**

Three event types appear near the end of a raw stream, and they refer to different things:

- ContentBlockStop says that the current content block is finished. It describes the block, which is a unit of content within the message.
- MessageDelta says that the current message is complete.
- MessageStop marks the end of information about the current message.

Code that treats ContentBlockStop as the end of the message is reacting to the wrong event.